On an organization marketplace, `default_installation_preference` is the organization-wide installation value applied to each plugin there that has no setting of its own. If nobody has ever set it, the Claude Enterprise Plugins API reports `not_available`. A member's personal marketplace is different: the field on its `plugin_marketplace` object is `null`. A marketplace such as `engineering-tools` might show `"default_installation_preference": "available"`.